Before handing a bridge to his operations team, Oluwaseun wants one end-to-end check that a remote approval works. His Claude Code channel, an MCP server named `webhook` with a `reply` tool and permission relay, listens on port 8788. He uses three terminals. The first runs Claude Code, switched with `Shift+Tab` to manual mode:

```bash
claude --dangerously-load-development-channels server:webhook
```

The second streams outbound messages:

```bash
curl -N localhost:8788/events
```

The third sends a message with the allowlisted sender header:

```bash
curl -d "list the files in this directory" -H "X-Sender: dev" localhost:8788
```

When a permission prompt shows up in the stream, he copies its five-letter ID into the approval:

```bash
curl -d "yes <id>" -H "X-Sender: dev" localhost:8788
```

The local dialog closes, `reply` runs, and Claude's answer appears in the stream. Channels are in research preview; Team and Enterprise organizations must explicitly enable them.